In an Anthropic-hosted environment, Claude's fetch tool, GitHub API requests and Git operations on GitHub fall outside what a Claude Tag Bundle's stored secret covers. Apart from those cases, a session that uses the Bundle can send requests of any HTTP method to the hosts and paths listed for the secret, with Claude Tag attaching it. This access comes from a Bundle credential, which is added with the Claude API's beta Create Bundle Credential endpoint.